Slackbot is the AI assistant built into Slack, and Claude powers it. Anthropic's Salesforce case study, originally published Oct 26 2026, reported that 99% of Salesforce employees used Slackbot. It also reported that the assistant was driving an estimated 8.1 million hours of annualized productivity gains, a figure up more than 2x quarter over quarter.